AWS grants access in one case and Anthropic's account team in the other. A customer using Claude on Amazon Bedrock works through AWS, while one on Claude Models on Google Cloud (Google managed) goes through its Anthropic account team. Both routes lead eligible organizations to the beta Zero Data Retention offering for Claude's most capable models, called Enterprise Frontier Safeguards (EFS).